**I'd love to log a bit more about each call, like which tier handled it, whether it ran in the faster mode, and how many server tool calls happened. Does the response tell me?**

All three are in the `usage` object of a beta Messages API (`POST /v1/messages`) response:

- `service_tier` says which tier the request used: `"standard"`, `"priority"` or `"batch"`.
- `speed` gives the inference speed mode, either `"standard"` or `"fast"`.
- `server_tool_use` is an object reporting the number of server tool requests.

Any of these can be null, so your logging should accept missing values. Because `"standard"` is a valid value for both `service_tier` and `speed`, keep them in separate columns.